Changing how fans discover and experience live events is the goal behind a set of planned AI features: intelligent buying assistants, dynamic pricing tools, AI-powered event discovery and intuitive search that understands what a user intends. These were roadmap items for StubHub, a Claude customer, at the time of Anthropic's case study. StubHub's Timothy Addison said the company saw its work with Anthropic spreading across the entire business.